**Q: What goes in Claude for Manufacturing's short report summary, and in what order?**

The plugin's shared reply rules list six items, each one sentence, for the summary sent when the full report page was written:

1. Safety first, one line per item: a safety-flagged record, a record under "Blocked — safety status unknown", or "Safety status: not assessed".
2. Site, production day and freshness state (data complete, or the gap).
3. The headline: good output against plan, and OEE (overall equipment effectiveness) or why it is not computed.
4. Up to three exceptions, one line each.
5. Decisions waiting today, or "No decisions waiting today."
6. The full page's URL or file path.

Lockout lines come first, in full, and do not count toward the 200-word limit.